`.default_header("anthropic-version", "bedrock-2023-05-31")` is a call on the Bedrock client builder in the Anthropic Rust SDK. It sets the API version header to `bedrock-2023-05-31`, and it is required for Claude models numbered 4.6 or lower on Amazon Bedrock's `bedrock-runtime` endpoint. One such model is Claude Opus 4.6, with the ID `global.anthropic.claude-opus-4-6-v1`.

```rust
use anthropic::platforms::bedrock;
// ...
let client = bedrock::ClientBuilder::from_env()
    .region("us-west-2")
    .default_header("anthropic-version", "bedrock-2023-05-31")
    .build()?;
```

The call is chained onto the builder before `.build()?` produces the client.